**How long connecting Ontra to Claude takes**

Ten minutes before a client call, a tax adviser named Rashid decides he would like his Ontra records reachable from Claude. He has been burned by tools that took an afternoon to install, so he wants to know how much time this needs and what he must have ready.

Ontra's listing in the Claude marketplace says that setting up the Ontra MCP Server, which lets users query Ontra data from Claude and other AI tools, takes about a minute. The method is what the listing calls "a quick OAuth flow," an authorization step completed with the user's Ontra credentials. What Rashid needs at hand is his Ontra login. The listing has an "Add to Claude" button, which opens in a new tab. The one-minute figure is Ontra's own estimate.